No SDK script is needed for a quick look at what an agent saved to `/mnt/session/outputs/` in a Claude Managed Agents (beta) cloud session. A single shell command asks the Files API for that session's files, given the session ID and the required beta header value. The result also includes the input files mounted on the session. The command belongs to the `ant` CLI:

```
ant beta:files list --scope-id <session_id> --beta managed-agents-2026-04-01
```